The founder of a software business suspects that much of his ten-year-old database is no longer used, yet migration quotes price every routine as if it were live.

Arborgold, a software company, was the flagship engagement for Caylent Accelerate, and one of its earliest. Accelerate is the Claude-based agentic delivery system from the consultancy Caylent. Arborgold had carried its SQL Server estate for more than a decade, with 2,500 stored procedures across five database clusters. The target was Amazon Aurora PostgreSQL.

Accelerate started by reading the whole estate, and the first finding changed the project. Of the 2,500 procedures, 1,850 were dead code that no workload had touched in years. Anthropic's case study notes that a manual team would have translated those objects anyway. Claude classified every object, retired the dead ones, translated the active procedures and validated each through Accelerate's guardrail agent.